Questions about a messaging account's details, its balance, its onboarding or its KYC status can be put to Claude when the Sent connector is added, and feedback on the connector can be passed to the Sent team the same way. Feedback goes through `feedback.send`, and Sent's tool list also contains `account.get`, `balance.get` and `onboarding.status`.